**Q: I've bought Claude usage credits a few times and lost track of the dates. How do I find out when they run out, and will anyone warn me?**

Open the Usage page in Claude's Settings, where your expiration dates are shown. Anthropic also emails you before your purchased credits expire. Usage credits are the pay-as-you-go balance for Pro, Max, and Ultra plans, and those purchased on or after December 7, 2026 generally expire 12 months after purchase, with unused amounts removed from your balance. Credits bought before that date don't expire, and dates may vary in certain countries. For new purchases, the expiration date also appears before you confirm.